To find new course activity, a call-center operator's Python job downloads every staff record each morning and compares it with yesterday's file. The developer would like the server to do the filtering.

The Admin API's Claude Academy enrollments endpoint (Claude Enterprise only, not with HIPAA readiness enabled) can. An enrollment is one member's record in one course. After the first run, the job passes the largest `updated_at` it has read as `updated_at_gte`:

```python
last_updated_at = "2026-10-08T18:04:10.250000Z"

enrollments = client.organization.academy.enrollments.list(
    updated_at_gte=last_updated_at,
    order_by="updated_at",
    order="asc",
    limit=1000,
)
```

The timestamp is `UpdatedAt` in C# and Go, `updatedAt()` in Java and `updatedAt` in PHP.

Three limits apply. Unchanged enrollments can come back again. Enrollments that left the list aren't reported. An enrollment might be skipped when its member rejoins the organization, or when an email address or course title changes.